Working across two programming languages, Mei notices that signing a Model Context Protocol (MCP) client in to a server feels awkward in each, and she keeps wrapping the library code in her own helpers. She wonders whether reporting her experience would ever reach the people who write those libraries.

The MCP Authorization Interest Group has that link. MCP SDKs ship the auth client implementations, so SDK Maintainers are one of its related groups, and the group's findings are meant to inform cross-SDK auth ergonomics and defaults. Mei can describe what her helpers work around in a thread in the `#auth-ig` channel on the MCP Contributors Discord, or request a slot on the biweekly call by replying in the agenda thread. The group particularly seeks MCP client and server implementers who ship authorization support.